A worksheet for a class, practice for a language or a birthday can each call for a crossword puzzle to print, built from a list of words, a topic, a vocabulary unit or facts about a person. Requests of this kind are the described use of one component in Pagespool's Crossword Puzzle Maker plugin, found in the Claude marketplace. That component is named crossword-puzzle-maker.